An engineering manager keeps running into the same wall: his team finishes a patient-facing AI feature, sends it to the clinicians for sign-off, and they push back because they never saw it take shape. The Wondr Health project handled this differently. While building Wonda, Wondr's Claude-powered AI coach, the team gave clinical and coaching staff a testing console where they could try Wonda's responses across six user personas without engineering support. The Wondr Health case study credits that console with earning the clinical team's trust. The team put it this way: "Getting them into the tool early, as a partner in evaluation, not a gate at the end, was what built that confidence." For the manager, the lesson from Wondr is to hand clinicians a way to test the assistant themselves while it is still being built.